`"github.com/anthropics/anthropic-sdk-go/v2/option"` is the package that holds client options in the Claude API Go SDK, separate from the main `anthropic` package. Its options are passed as arguments to `anthropic.NewClient`. `option.WithHeader` sets a header, while `option.WithAPIKey` sets an explicit API key and is meant only for cases where a specific key must be injected.

```go
import (
    "github.com/anthropics/anthropic-sdk-go/v2"
    "github.com/anthropics/anthropic-sdk-go/v2/option"
)
```

```go
client := anthropic.NewClient(option.WithHeader("anthropic-workspace-id", "wrkspc_..."))
```